**`version.content`: the body of a past memory version**

`version.content` holds the full text of a memory version, the immutable snapshot created whenever a memory in a Claude Managed Agents memory store (beta) changes. The field comes from fetching a version individually, as this Python example does:

```python
version = client.beta.memory_stores.memory_versions.retrieve(
    version_id,
    memory_store_id=store.id,
)
print(version.content)
```

In C# and Go the field is spelled `Content`. Alongside the body, the response includes the same fields that a version listing returns, such as `id` and `operation`.